**Midnight UTC boundaries for tenant usage key requests**

Tenant usage keys in Claude for Government (beta) read usage and estimated cost from the Analytics API in full days. The range has to begin at midnight UTC, as in `starting_at=2026-10-01T00:00:00Z`, and `ending_at`, if sent, must also fall on midnight UTC. The `time_bucket_width` parameter is either omitted or given the value `1d`, and figures by hour require an organization's key. Correcting these values resolves the 400 error whose code is `whole_days_only`.